Data that moves to or from third parties through Claude Enterprise integrations is outside Anthropic's Business Associate Agreement (BAA), even in an organization that has accepted the agreement. The integrations with these uncovered third-party data flows are Claude in Chrome, Enterprise Search (also called "Ask Your Org") and MCPs/Connectors. One more feature can be used without BAA coverage, and that is Skills.